A developer who hesitates to let Claude Code work on shared or important code can review the intended changes first. Pressing Shift+Tab cycles the modes, and once "plan" is showing, Claude lays out the changes it proposes and the files they affect. The code stays unmodified until the developer gives approval. This feature is plan mode, and it is the recommended answer to anyone asking how to trust Claude Code with their code.